A house cleaner has a disagreement with a client on a Tuesday afternoon. She knows that organizers have spent years learning about workers' rights, but none of them is standing in the kitchen with her, and she wonders whether that knowledge can reach her during the workday.

The National Domestic Workers Alliance (NDWA), which represents nannies, house cleaners, and home care workers, built Ask Aya for this gap. Ask Aya is an AI support tool built on Claude, Anthropic's AI model. Its purpose is to bring decades of organizing and rights knowledge to domestic workers at the moment they need it. The tool is also governed by the workers it serves, so cleaners, nannies, and home care workers have a say in how it develops.